For steering Claude Sonnet 5 away from "AI slop," meaning generic-looking frontend output, there is a short route and a more thorough one. The short route is a system-prompt directive in `<frontend_aesthetics>` tags, which works well next to a concrete design spec or a prompt that has the model propose options first. Developers who want the subject covered more fully can open `plugins/frontend-design/skills/frontend-design/SKILL.md` in the anthropics/claude-code repository on GitHub, which holds the frontend-design skill.